The combinations in a measured latency search on a Claude API workload follow a fixed list. The first has every change off. The second turns on every kept change that is not a trade, a trade being a kept change that costs quality or money. The rest take that second set and add, one at a time, each trade and each "can't tell" change (one whose result fell within the noise) still in play. Changes that were sized from the logs are not crossed.